# Acceptance test plan for the switch from Claude Sonnet 5 to Claude Sonnet 5.6

Scope: a Messages API service whose requests already succeed on `claude-sonnet-5-6`. The checks below cover behavior that changes without an error.

**Test 1: effort level.** Find every request that leaves effort unset. Those ran at `high` on Claude Sonnet 5 and run at `medium` on Claude Sonnet 5.6. Pass when each call site either sets `high` explicitly to hold the old level or uses a level picked after testing several.

**Test 2: token usage.** Send a handful of complete production requests to both models and compare usage. The two models share a tokenizer, but the number of tokens that the API adds for the system prompt and tools can differ. Pass when the differences are recorded.

**Test 3: stored conversations.** List the account that produced each saved conversation. Thinking blocks from Claude Sonnet 5.6, which hold its reasoning, are valid only in that account or a linked one, and the API drops them in any other. Pass when replay jobs go through the original account.

**Test 4: short prompts.** Collect prompts between 512 and 1,023 tokens. Claude Sonnet 5 needed 1,024 tokens before prompt caching applied, while Claude Sonnet 5.6 needs 512. Pass when each of these prompts has been considered for caching.

**Test 5: mid-conversation changes.** Review flows that need new instructions or tools after the first turn. Claude Sonnet 5.6 accepts system messages added partway through a conversation and, in beta, tool changes. Both are new relative to Claude Sonnet 5. Pass when the team has decided whether to adopt each, with the beta status noted.